**Is there a Claude plugin that can put a website or dashboard online for me without leaving the chat?**

Tiniest Cloud is a plugin listed in the Claude marketplace on claude.com for that purpose. According to its listing, it lets you build apps, websites, dashboards and reports and put them online directly from Claude, using the Tiniest Cloud connector. The listing describes the number of projects as unlimited and calls the hosting "free and secure." Those descriptions are the listing's own claims about the product. The marketplace page offers an "Add to Claude" link, which opens in a new tab.